A video platform's encoding job prints partial output for several minutes, but Claude hears nothing until the job ends. The team built its agent on Anthropic's reference Python loop for async tools, the Messages API feature in which a slow call gets a `"running"` result first and another result later.

What the team needs is progress updates, which that loop omits. Two of its functions have to change. `take_finished` is the code that waits for results and collects them, and as written it deals only with calls that have finished. It must also pick up new output from calls that are still running. `add_results`, which puts tool results into `messages`, needs changes as well: it has to distinguish a call's first running result from a later update, since `status` is identical in both.